**Review comments on a migration plan: Claude Enterprise to Claude Desktop on AWS**

An admin drafted four lines about model access for a move from a Claude Enterprise plan to Claude Desktop on 3P, which is Claude Desktop on a cloud provider. Each line needs a change.

> 1. Our custom roles and model access settings stay as they are.

Those settings are made in the Claude Enterprise organization. After the move, our own Claude Desktop on 3P configuration determines which models the picker offers. Add a task to set them up again.

> 2. For the Claude Code CLI, set `availableModels` in managed settings.

The setting is right but incomplete. Add `enforceAvailableModels` to cover the Default option. The plan should also name a delivery method, because on a cloud provider the setting arrives by file or OS policy, or through a Claude apps gateway.

> 3. Deny `bedrock:InvokeModel` to block the model that the pilot team already uses.

Denying `bedrock:InvokeModel` by IAM policy or service control policy is the way to block a model from the start. This model is already in use, so deny all Bedrock actions on its ARN (its AWS resource identifier). Either control takes effect at AWS, outside the app.

> 4. Move the team that uses the Life Sciences Verification Program to Bedrock with everyone else.

That program is in beta and not yet offered on third-party platforms. The team's access under it remains on Enterprise plans, Team plans and the API. Each access program lists its supported platforms, so check the list for every program we use.